**Are Claude Tag path prefixes compared segment by segment, like routes in a web framework?**

They're compared as starting text. In the Claude Tag API (beta, Claude Enterprise organizations only), `path_prefixes` lists the paths that get a credential, and the final slash changes the match. With `/v1/data`, every path that begins with those characters matches, including the sibling `/v1/data-2`. With `/v1/data/`, paths under that folder match, but the bare `/v1/data` doesn't.

Pick the slashed form when similarly named endpoints must stay out, and remember that it excludes the collection path itself. Either way, path prefixes don't replace the service's own permissions. Limit what the secret can do at the service as well.